**Outbound connections of the MCP tunnel stack in Claude Enterprise**

The tunnel stack is the set of components that you deploy to run an MCP tunnel in Claude Enterprise. Its network footprint points in one direction: it needs DNS and outbound connections, and it needs no inbound firewall rules. The connections differ by component and by the phase in which they occur.

At runtime, two components are active. The tunnel client, `tunnel-client`, holds long-lived connections to `elm.relay.anthropic.com` and `maple.relay.anthropic.com` on TCP 443. The stack's proxy, `mcp-proxy`, connects to your MCP servers. Its ports and protocols have no fixed value, because they are whatever you configured in your routes.

The setup component, `setup`, has a different destination. It reaches `api.anthropic.com` on TCP 443 during each run with a setup token. Such runs are not limited to the first deployment: a later replacement of the certificate authority (CA) is also one of them, so this destination matters again after the tunnel is working.

Installs and upgrades add two more groups of connections, both on TCP 443:

- Helm, cluster nodes, and Docker connect to `us-docker.pkg.dev`, or to your own registry mirror.
- cosign, which performs verification before an install or upgrade, connects to `us-docker.pkg.dev` and `tuf-repo-cdn.sigstore.dev`.

Read by destination, the list has three Anthropic hostnames (two relay hostnames for the tunnel client and the API hostname for setup), the registry and Sigstore hostnames for install-time work, and your own MCP servers.